Polly, a team engagement plugin in the Claude marketplace, lists twelve tools on its page:

```
cancel_draft
close_polly
create_polly
draft_polly
get_draft
get_polly
get_polly_results
list_pollys
reopen_polly
search_templates
send_reminder
update_polly
```

These tools belong to a plugin that the listing describes as creating polls, surveys, standups, Q&A and more inside Claude, then retrieving and analyzing the results. Among them, `get_polly_results`, `send_reminder` and `search_templates` sit alongside `create_polly` and `update_polly`.